**`web_fetch`: stricter about URLs, more expensive per call**

`web_fetch` received two changes in version 0.20.0 of self-hosted Claude Managed Agents. It began to fetch only URLs that come from certain sources and to refuse the rest. It also began to make one extra model request on every call, a request that your inference provider bills. A URL that originates somewhere else, such as a system prompt, should be sent in a user message so that the tool can fetch it.